To see how each supporting argument of an investment thesis is holding up, Claude can keep a running table with a row per pillar and four columns: Pillar, Original Expectation, Current Status and Trend. In the illustrative rows, "Revenue growth >20%" is marked Stable, "Margin expansion" is Concerning and "New product launch" is on Watch. This table is the thesis scorecard, Step 3 of the thesis-tracker skill in Anthropic's anthropics/financial-services repository.